**Building an iOS-style mobile screen for "Sign up with Claude": which logo asset, and can I eyeball the spacing?**

*No web view here, so none of the CSS applies to me.*

Use `claude-logo.svg`, the logo file for Claude sign-in and Linked billing buttons drawn without HTML in mobile or desktop apps. Don't eyeball the spacing: a native button takes the web button's colors and sizes, such as a 40-pixel height, a 20 by 20 pixel logo in `#D97757`, and a 10-pixel gap at 14-pixel text. If you resize it, scale those together, leaving the 1-pixel border and the focus outline unchanged. Hide the logo from screen readers, as the web markup does with `aria-hidden="true"`, because the words already name the button. Claude Platform OAuth is a prerelease Beta Service that can change and might not be suitable for production.